**Do I still need that extra hook next to `can_use_tool`?**

*An older Python project that I inherited registers a `PreToolUse` hook that does nothing but return `{"continue_": True}`. A teammate says it's dead code. It uses the Claude Agent SDK with an approval callback.*

Check the installed SDK version before deleting it. With Python Claude Agent SDK versions before 0.2.140, an application that uses `can_use_tool` (the callback that receives Claude's approval requests and questions) must also register a `PreToolUse` hook returning `{"continue_": True}`. The hook's purpose is to keep the input stream open for the callback, so on those versions it is doing real work. The requirement applies to versions before 0.2.140. On 0.2.140 or later, passing `can_use_tool` to `ClaudeAgentOptions` doesn't call for that extra hook.